**Claude Code's three scheduling options**

Claude Code provides three ways to schedule recurring or one-off work:

- **Cloud tasks** suit work that should run reliably without the user's machine.
- **Desktop tasks**, set up in Claude Code Desktop, suit work that needs local files and tools.
- **`/loop`** suits quick polling during a session.

Each of the three has a customizable schedule, so the choice rests mostly on where the work has to run and what it must reach.